**When the agent's evidence and the advisor disagree**

*Say my Claude Haiku 4.5 agent read a config file showing one thing, and the advisor recommends the opposite. Or its own test passes. Who wins?*

Under Anthropic's alternative Haiku coding prompt for the advisor tool (beta, Claude API), advice from the stronger model gets serious weight but isn't absolute. The executor adapts when a recommended step fails empirically or primary-source evidence contradicts a specific claim. A passing self-test doesn't qualify: it indicates the test isn't checking what the advice is checking.

For your config case, where data was already retrieved, the executor is told not to switch silently. It makes one more call to reconcile: "I found X, you suggest Y, which constraint breaks the tie?" The advisor saw the evidence but may have underweighted it.